Letting users of Claude Desktop on 3P sign in to Microsoft Foundry with their own Entra ID accounts takes two identifiers from an Entra ID app registration that has the Cognitive Services scope. Copy the registration's Directory (tenant) ID and its Application (client) ID, then distribute them in the managed configuration. From version 1.9255.0, the tenant ID goes in the string key `inferenceFoundryTenantId` and the client ID goes in the string key `inferenceFoundryClientId`.